An export of Claude Enterprise session transcripts can hold fewer sessions than users actually ran, and four rules explain such gaps. Zero data retention (ZDR) removes the local sessions, those on users' machines, that it covers. HIPAA readiness limits local results to Cowork and Claude Code. A Claude Code cloud session appears only as part of a project in the new projects experience. Claude Code run through a third-party cloud platform such as Amazon Bedrock, or authenticated with a Claude Console Developer API key, is not returned. These are the exclusions of the Compliance API session endpoints.